**Is the browser toolset's token overhead fixed?**

*I've been treating the roughly 6,600-token cost of Claude's browser use tool as a constant in my cost model. A teammate says it moves depending on configuration. Who's right?*

Your teammate. The figure of about 6,600 input tokens describes `browser_toolset_20260801` with its default set of 27 member tools, the individual actions such as `read_page` and `left_click`. Four further members are optional, and turning on all four raises the definition overhead by about 880 input tokens. The count can also go down: disabling members through the toolset entry's `configs` field reduces it. At least one member must stay enabled, since the API returns an `invalid_request_error` for a `configs` that leaves none on.